Worried that hard-coded addresses will go stale overnight, the maintainer of a translation agency's job portal hesitates to put Anthropic's ranges into the firewall configuration. A colleague argues the opposite: once they're added, every Anthropic connection will match forever. Both are partly wrong.

Anthropic uses fixed IP addresses for outbound connections (Anthropic to your systems) and inbound connections (your network to Anthropic), and these don't change without notice. Writing them into firewall rules is reasonable.

They don't carry all traffic, though. On Claude Platform on AWS, and on some other clouds and regions, some calls come from unlisted addresses that can change. If the portal runs on one of those, a rule that admits only the outbound ranges `160.79.104.0/21` and `153.61.208.0/20` can turn away some calls. Confirm which platform and region the portal uses before depending on the allowlist.